**Low disk space can end a Claude Code goal**

Renewing a claude.ai login can fail when the disk holding Claude Code's config directory has too little room. If Claude Code is handling its own credentials, that failure is one you have to fix, so the completion condition set with `/goal` gets cleared. Make room on that particular disk and run `/goal` with your condition once more. The marker in the warning that identifies this cause is `(disk full)`.